**`is_error` for cancelling a custom tool call after an interrupt**

`is_error` set to `true` on a tool result cancels an allowed custom tool call in Claude Managed Agents (beta). It matters after `user.interrupt`, because a thread of a workflow run (an agent-written program running in the background) might still have a tool call waiting on your client, and each such call needs an answer. Put the reason as text in `content`. A call that asks for confirmation is cancelled differently, by denying it.

In Python, where `event` is the `agent.custom_tool_use` event:

```python
client.beta.sessions.events.send(
    session_id,
    events=[
        {
            "type": "user.custom_tool_result",
            "custom_tool_use_id": event.id,
            "is_error": True,
            "content": [{"type": "text", "text": "Cancelled: the user interrupted the session."}],
        },
    ],
)
```